**Setting `strict` or `cache_control` on a helper-defined tool**

When a tool built with a helper needs `strict: true` or `cache_control: { type: 'ephemeral' }`, the field goes in the same object as the tool's name, schema, description and `run` function. Spell it the way the API does, and the Anthropic TypeScript SDK passes it along unchanged. This holds for any tool definition field, in each of the beta helpers `betaTool`, `betaStandardSchemaTool` and `betaZodTool`.

```ts
const addTool = betaTool({
  name: 'add',
  description: 'Add two numbers',
  inputSchema: {
    type: 'object',
    properties: { a: { type: 'number' }, b: { type: 'number' } },
    required: ['a', 'b'],
  },
  strict: true,
  cache_control: { type: 'ephemeral' },
  run: (input) => String(input.a + input.b),
});
```